Claude Managed Agents uses the same US-only pricing as the Messages API. An agent's model configuration can pin `inference_geo`, which fixes the geography that serves model requests for sessions running that agent. With the pin set to `"us"`, those model requests cost 1.1x the standard rate. The parameter is supported on Claude 4.6 and later models. A pin can be overridden when a session is created, and an agent without one follows the workspace's default inference geo on each request.